**What a parser can read from a join request record**

Code that reads join request events from the Compliance API feed (`GET /v1/compliance/activities`) should expect only the common fields: the `actor`, plus `type`, `id`, `created_at`, `organization_id` and `organization_uuid`, all five of which are optional. Nothing specific to the event type is added. This minimal shape applies to a user's request to join (`org_join_request_created`), an instant approval (`org_join_request_instant_approved`), an admin's dismissal (`org_join_request_dismissed`) and an admin's bulk dismissal (`org_join_requests_bulk_dismissed`).